Anthropic suggests two prompts for evolving an idea into an output with Claude Fable 5 in Claude Cowork. The first asks Claude to interview the user: "Before you start, ask me everything you need to know to get this right." The second asks for directions: "Here is roughly what I want. Give me three ways you could take it, with a quick sample of each."